**Q: I found a plugin I like while browsing claude.com/marketplace. There's a button labeled Claude Code. Does clicking it install the plugin for me?**

No, the click doesn't install anything. On claude.com/marketplace, a plugin's **Claude Code** button copies an install command. The command is in shell form, so you run it in your shell rather than typing it as a slash command inside a session:

```text
claude plugin install <name>@claude-plugins-official
```

Here `<name>` stands for the plugin's name, and `claude-plugins-official` is Anthropic's official plugin marketplace. Claude Code adds that marketplace for you the first time you start an interactive terminal session. Afterward, `claude plugin list` shows the installed plugin.